**`CLAUDE_CODE_RETRY_WATCHDOG_USAGE_LIMIT_RECHECK_MS` in Claude Code**

`CLAUDE_CODE_RETRY_WATCHDOG_USAGE_LIMIT_RECHECK_MS` (v2.1.305 or later) sets the minimum interval, in milliseconds, between checks of whether a usage limit has already been lifted. The checks run while a request waits for that limit to reset with `CLAUDE_CODE_RETRY_WATCHDOG` set, and a lifted limit sends the request at once. Valid values are whole numbers in plain digits from `60000` (one minute) to `10800000` (three hours). Unset or out of range means no checks. Only a claude.ai subscription's session or weekly limit is checked, only while usage credits aren't in use, and never while `CLAUDE_CODE_DISABLE_NONESSENTIAL_TRAFFIC` is set.